A retail analytics assistant built on Claude Platform's Messages API lets shoppers' account managers connect a warehouse database halfway through a chat. The developer can't describe the query tool at the start, because the database isn't connected yet.

Inline tool definitions, a beta, fit this case. With the `inline-tools-2026-09-15` beta header, you append a message with `role: "system"` whose `content` holds a `tool_addition` block. That block can define a tool by value, meaning it carries the tool's complete definition instead of naming a tool already declared in `tools`. The same mechanism handles a tool whose schema changes later in the conversation.

The header is accepted on the Claude API, Claude Platform on AWS, Claude Models on Google Cloud (Anthropic managed) and Microsoft Foundry, on models that support mid-conversation system messages, such as `claude-opus-5-6`.